After many rounds of prompt edits, a team building a patent licensing dashboard still sees Claude's summaries drift from the way their specialists write. The prompt has grown into a long list of house rules and exceptions, and reviewers keep rewriting the output by hand.

When standard prompt engineering is not enough, fine-tuning is an advanced technique for improving how Claude generates summaries. It means training Claude on a custom dataset that lines up specifically with a team's legal summarization needs, so that Claude adapts to that use case. For this team, the dataset would pair the original licensing agreements that were summarized poorly with the summaries their specialists corrected. The model is retrained on those examples, and more can be added later wherever it underperforms. One condition shapes the plan: Amazon Bedrock is currently the only place where Claude can be fine-tuned.